**Am I right that the Migration to AWS plugin picks the AWS counterpart for each Google service, like Fargate for Cloud Run?**

Yes. That is the job of the Design phase, the third of five phases in the workflow of the Migration to AWS plugin, which is listed in the Claude plugin marketplace on claude.com. Design maps each Google Cloud Platform (GCP) service to its AWS equivalent. The listing gives two examples of this mapping: Cloud Run goes to Fargate, as you said, and Cloud SQL goes to RDS. The phase comes after Discover and Clarify and before Estimate and Execute.